**Briefing: Claude Sonnet 5 keeps its introductory price**

*What was announced.* On August 10, 2026, Anthropic posted an entry in the Claude changelog titled "Claude Sonnet 5 introductory pricing is now the standard price." The rates that had been the model's introductory pricing became its standard pricing on unchanged terms.

*The rates.* Claude Sonnet 5 is priced by the token, the unit in which a model's text is counted. Input tokens are those sent to the model, and output tokens are those that it generates. Anthropic stated two figures:

| Token type | Claude Sonnet 5 price |
|---|---|
| Input | $2 per million tokens |
| Output | $10 per million tokens |

*Who it concerns.* The entry lists its account type as API and its department as Engineering, so it applies to API accounts, the accounts through which developers build on the model.

*What Anthropic told developers.* The entry said that Claude Sonnet 5 "will stay at $2 per million input tokens and $10 per million output tokens." It added, "You can keep building on it at the price you have today." Neither figure went up or down with the announcement. The change was in the status of the price: until then it was described as introductory, and as of the August 10, 2026 entry it was the standard price for Claude Sonnet 5.